CLI sign-in takes two actions: install the `ant` command-line tool, then log in with it. It is the Claude API authentication path for a developer working on their own computer.

```bash
curl -fsSL https://platform.claude.com/install/ant.sh | sh
ant auth login
```

The install command shown runs on macOS, Linux and Windows Subsystem for Linux (WSL). Once the login finishes, requests from your code reach Claude under your own identity, and their scope is a single workspace in your Claude Console organization.